**Is there a Claude plugin that helps with BigQuery reporting, like GA4 or Search Console data?**

Yes. Google BigQuery - Automations.app is a plugin listed in the Claude marketplace for this kind of work. Its listing names four jobs. It plans and reviews reporting written in GoogleSQL, the SQL used with BigQuery. It estimates what a query will cost. It audits metadata. It also helps build reliable reports in three areas: GA4 export, Search Console and ecommerce. For someone with a GA4 export report to design or a Search Console query to check, the listing describes both the planning side and the review side.